Plugin activity and connector activity have separate organization analytics endpoints in the Anthropic Rust SDK. Plugin activity is fetched with a `GET` to `/v1/organizations/analytics/plugins` and arrives as `Page<BetaAnalyticsPluginActivity>`; the beta method is `client.beta().organization().analytics().plugins().list(PluginListParams)`. Connector activity is fetched with a `GET` to `/v1/organizations/analytics/connectors` and arrives as `Page<BetaAnalyticsConnectorActivity>`; the beta method is `client.beta().organization().analytics().connectors().list(ConnectorListParams)`.

```rust
// plugin_params: PluginListParams -> Page<BetaAnalyticsPluginActivity>
client.beta().organization().analytics().plugins().list(plugin_params).await
```